The copyright policy of the Model Context Protocol (MCP) project leaves ownership with the copyright holder. Participants acknowledge that the copyright in all new contributions is retained by its holder, and that those contributions count as independent works of authorship. MCP does not require any contributor or copyright holder to assign copyrights to the project.